**Our spend alert polls every half hour and fires on spikes. Will it react just as fast on the Usage and Cost Analytics API?**

Expect it to lag. Usage data in the legacy Usage and Cost API typically appears within about 30 minutes, and its cost data is daily. The beta Analytics API typically refreshes within 4 hours of the underlying usage and can take up to 24 hours, so a spike may surface hours after it happened.

Have the alert read `data_refreshed_at`, a timestamp included in every response. Usage after that moment is missing or partial, so a low number for the latest hour says little. The timestamp isn't a completeness guarantee for earlier periods either, because usage before it might also be missing or partial.